Moving a museum's exhibit-labeling agent to a freshly provisioned server, a developer runs the worker under a dedicated user account. Sessions with saved notes now stall, and the log shows `cannot create the memory store's folder` along with `the worker host must make this mount path writable`.

A self-hosted worker for Claude Managed Agents (beta) mounts each memory store, the agent's saved files, as a directory under `/mnt/memory`. These two messages mean that the user the worker runs as cannot create directories there.

Create `/mnt/memory` on the host and `chown` it to that user. macOS hosts follow a separate preparation procedure instead. Once the host is fixed, send a `user.interrupt` event to a session left `idle` by the failed mount, so that its work is queued again and the mount is retried.